# How to buy a Claude usage bundle

A usage bundle is a prepaid block of usage credits, which are the credits that cover your use of Claude after you pass your plan's included limits. These steps apply to the plans that offer bundles: Pro, Max, Ultra, and Team.

## Before you start

Turn on usage credits first. Bundles can't be purchased until usage credits are enabled, so set them up for your plan if you haven't yet.

Choose a size with care as well, because bundle purchases are non-refundable. Bundles also expire, and the timing depends on your plan and on where you live. Check the expiration terms that apply to you before you pay.

## Pick a size

| Bundle | Discount | You pay |
| --- | --- | --- |
| $50 | 10% | $45 |
| $250 | 20% | $200 |
| $1000 | 30% | $700 |

Anthropic can change prices and plans at its discretion.

## Make the purchase

1. Open **Settings > Usage** (claude.ai/settings/usage).
2. Click "Buy usage."
3. Select a bundle size.
4. Confirm your purchase.

The discount is applied automatically at checkout, so you do not have to request it. If you select the $250 bundle, for example, 20% comes off and the price is $200. Selecting the $50 bundle takes 10% off for a price of $45, and the $1000 bundle takes 30% off for a price of $700.